**Q: What headers does List User Activity need, and what shape is the response? My first call is going into a script today.**

List User Activity (`GET /v1/organizations/analytics/users`), a beta analytics endpoint of the Claude API, accepts an optional `anthropic-version` header whose value is a string. It is available to organizations on a Claude Enterprise plan, and the API key must have the `read:analytics` scope.

```bash
curl https://api.anthropic.com/v1/organizations/analytics/users \
    -H 'anthropic-version: 2026-10-21' \
    -H "Authorization: Bearer $ANTHROPIC_API_KEY"
```

The response has a `data` array, and each element is a `BetaAnalyticsUserActivity` row holding activity metrics. Next to `data` is `next_page`, an opaque cursor that you send back as the `page` query parameter. It is null when there are no more results.